**Edited three files and created a fourth**

After you change three Claude API resource files that are already recorded in `claude-lock.json`, the lockfile mapping files to resources, one command picks up all three without any paths. A fourth file you just wrote under the lockfile's directory isn't tracked yet. If you're working at a terminal, it appears in a list of untracked resource files, with an offer to add it. That listing and offer depend on having a terminal. The command, in `ant` CLI 1.30.0 or later, is `ant apply` with no arguments.